# Worked example: preparing to use only Claude Code with Claude Models on Google Cloud (Anthropic managed)

Priya wants Claude Code to run through her company's Google Cloud project and has no plans to write Python. With this service, Anthropic operates the Claude API and Google Cloud controls access, so she will sign in with her Google credentials.

**Prerequisites.** She needs the project, the gcloud CLI, and Claude Code version 2.1.307 or later. Python 3.10 or later is required only for calling Claude from Python, so she skips it. She runs `claude --version`, sees an older version, and runs `claude update`.

**The admin's part.** Her admin has already finished the one-time project setup, from the Google Cloud Marketplace subscription through copying the workspace ID. Priya asks for that ID.

**The gcloud login.** Having just installed the gcloud CLI, she runs `gcloud auth login` (`gcloud init` would also do). The role grant below needs this login, which is distinct from the Application Default Credentials (ADC) sign-in.

**Three of the four access steps.** In order, she sets the project, grants `roles/claude.user`, and signs in with ADC. She has permission to change the project's IAM policy; otherwise her admin would run the second command for her.

```bash
gcloud config set project my-project-id
gcloud projects add-iam-policy-binding \
  my-project-id \
  --member="user:you@example.com" \
  --role="roles/claude.user"
gcloud auth application-default login
```

The fourth step, setting two environment variables for the SDK client, doesn't apply to her. Claude Code gets the project ID and workspace ID from its own settings file, where three variables connect it to the project.